Writing a million tokens to the prompt cache costs $10 USD for the 5-minute cache or $16 USD for the 1-hour cache, and reading a million cached tokens costs $0.20 USD. Base input is $8 USD per million tokens, and output is $40 USD per million. A workload with 2 million base input tokens and 500,000 output tokens therefore comes to $36 USD. This price list is shared by Claude Fable 5.2 and Claude Mythos 5.2.